The client database at a survey-analysis company has a single column called "key ID", meant to hold whatever each client returns after creating an encryption key.

One column doesn't fit every cloud. When a customer creates its own key for Enterprise Frontier Safeguards (EFS), in beta on Claude Platform, what it sends back to the vendor depends on where the key lives:

- **AWS KMS:** the key's ARN.
- **Google Cloud KMS:** the key's full resource name.
- **Azure Key Vault:** three values, namely the vault URI, the key name and the tenant ID.

The vendor registers the key with Anthropic using these details. Before that, it confirms that the AWS account, Google Cloud project or Azure tenant in them belongs to the client, because Anthropic doesn't check who owns a key.